**As I read it, the copyright license I'd grant under the Anthropic Terraform project's CLA can't be revoked, and it extends to downstream recipients too. True?**

True on both points. Section 2 of the Anthropic Terraform project's Individual Contributor License Agreement (CLA) v2.2 has you grant a copyright license to Anthropic, PBC and to recipients of software that Anthropic distributes. Subject to the agreement's terms, that license is perpetual, worldwide, non-exclusive, no-charge, royalty-free and irrevocable. It permits the licensees to reproduce, prepare derivative works of, publicly display, publicly perform, sublicense and distribute your contributions, along with such derivative works.